# Troubleshooting `roots/list` in MCP `2026-07-28`

These entries cover Roots, the Model Context Protocol (MCP) feature that lets a client name relevant directories and files for a server. It is deprecated as of protocol version `2026-07-28`, so they apply to existing implementations.

**A tool call returns `InputRequiredResult` instead of tool output.** The server needs input before it can finish. If `inputRequests` contains `{"method": "roots/list"}`, it is asking for the client's roots. After an original `tools/call` with id 1, the client sends `tools/call` again under a new id, such as 2, and includes the roots in `inputResponses` along with the `requestState`.

**The client hit an error while gathering roots.** It does not have to replay the initial call with an error message. Under the `InputRequiredResult` pattern the server is not waiting for a response.

**The server requests roots from a client that lacks the feature.** Servers SHOULD check for the `roots` capability before using it. A supporting client declares it on each request, in `_meta.io.modelcontextprotocol/clientCapabilities`, as `"roots": {}`.

**A root that worked earlier is gone.** Roots can become unavailable, and servers SHOULD handle that case. If the server caches root information, review that cache, since servers SHOULD cache it appropriately.

**The server touched a path outside the roots.** MCP does not block this. The fix belongs in the server, which SHOULD validate all paths against the provided roots and respect their boundaries during operations.